**Zoom for Claude: what can it pull from a recording?**

Among the recording-specific resources that the Zoom for Claude connector gives access to, its Claude marketplace listing names four: transcripts, summaries, next steps, and playback links. The listing introduces these with the word "including," so they are named examples of what is available for a recording. They are described separately from the broader meeting assets, such as AI summaries, docs, recordings, and whiteboards, which the connector also retrieves. A user who missed a recorded Zoom call could read its transcript or summary, check the next steps, and get a playback link.